Anthropic's canvas-design skill (in anthropics/skills on GitHub) has Claude embed a subtle reference to the user's topic in each artwork, and it says the reference must enhance the work's depth "without announcing itself." Someone familiar with the subject should feel it intuitively, while others simply experience a masterful abstract composition. The skill's comparison is a jazz musician quoting another song: only those who know will catch it, but everyone appreciates the music.